`user.custom_tool_result` is the event type that returns a custom tool's output to a Claude Managed Agents session. In the PHP SDK it is sent with `$client->beta->sessions->events->send()`. The `customToolUseID` key holds the ID of the `agent.custom_tool_use` event being answered, and `content` holds the output as an array of blocks, such as one text block.

```php
// $event is the agent.custom_tool_use event
$client->beta->sessions->events->send(
    $session->id,
    events: [
        [
            'type' => 'user.custom_tool_result',
            'customToolUseID' => $event->id,
            'content' => [['type' => 'text', 'text' => 'All 42 tests passed.']],
        ],
    ],
);
```